An eager teammate at a company selling a Claude-driven video captioning service offers to prepare the staff organization ahead of connecting it: sign in to the verification site, agree to the terms, and ask for no data retention.

All three offers should be declined. The goal is Enterprise Frontier Safeguards (EFS, in beta) for the internal organization, the separate one for staff use of Claude, and each of these actions can block the link if done from that organization before it is linked:

- opening the Verification Portal (https://portal.anthropic.com)
- accepting terms
- requesting zero data retention (ZDR)

The work begins on the other side. An admin of both organizations selects the organization carrying customers' traffic in the portal, finds the **Enterprise Frontier Safeguards** card under **Programs**, and follows its setup steps. The resulting link can't be undone.